Two tools matter in a property-management agent. One sends rent notices, and the landlord wants to see every notice first. The other tidies files, and the developer would like the server to judge those calls. She needs to know which calls will come back to her app for a decision.

In Claude Managed Agents, a call needs a client decision when it evaluates to `ask`, which happens in two cases:

- The tool has `permission_policy: { type: 'always_ask' }`, which suits the rent notices.
- The tool has `permission_policy: { type: 'auto' }` and the server reached no determination on that call.

So the file tool under `auto` can also produce approval requests, and her app must handle them. Either way, the tool-use event carries `evaluated_permission === 'ask'` and the client replies with `user.tool_confirmation`. Calls that the server denies under `auto` are separate and are never offered for confirmation.